**claude.ai/admin-settings/tags: opening a tag to chats and sessions**

The tags page in claude.ai, at `claude.ai/admin-settings/tags`, is where an owner makes a tag usable outside projects. The owner changes that tag's **Chats and sessions** setting to either **Optional** or **Required**. From then on, members can apply the tag to a chat or session that isn't part of a project. This step prepares for Usage and Cost Analytics API reports with chat and session tags, which are in beta for eligible Claude Enterprise organizations.